Spotting pending payments that are getting old takes one extra column: the number of days since each invoice. If a finance dashboard was built without it, the file does not need to be recreated. The same goes for a missing calculation, another tab or a feature that only came to mind later. Each of these can be requested by continuing the conversation with Claude, which makes additions and revisions to the dashboard it already created.